An admin counting seats might wonder whether letting members ask Claude questions on Claude Academy, or use its lesson tools for diagrams and quizzes, will change the total. It won't: no seat is consumed and none is added. The features are, however, limited to members who already hold a seat in the organization. Both points describe the "Claude in Academy" setting, which controls access to those Claude-powered features on Anthropic's learning site.